The clustering check in Claude for Manufacturing's root-cause-capa skill computes whether failures group by some factor, and it says what each grouping would point at:

- **Material lot:** the supplier. This is the signal that routes into what the plugin calls Chain 5.
- **Shift:** training, staffing, a handover, or an environmental swing overnight.
- **Operator:** training or a work-instruction gap, to be handled with care.
- **Machine or cell:** equipment condition, tooling, or a setup.
- **Position relative to a tool change:** tool wear, which usually also shows as a trend rather than a cluster.